Knitters spend whole months adapting sweater patterns in one chat thread, and the app's creator wants long threads shortened without tuning any settings yet. She also wants to know what she gets if she configures nothing.

The smallest form of threshold compaction (beta) in the Claude Messages API is an edit with only a type. With the Python SDK and Claude Opus 5.6:

```python
response = client.beta.messages.create(
    betas=["compact-2026-01-12"],
    model="claude-opus-5-6",
    max_tokens=16000,
    messages=messages,
    context_management={"edits": [{"type": "compact_20260112"}]},
)
```

Three defaults then apply. Summarizing begins when input reaches 150,000 tokens. `pause_after_compaction` is `false`, so the response carries on after the summary instead of stopping. `instructions` is `null`, so the model's own default summarization prompt is used. Because `max_tokens` also caps the summary, 16,000 is the recommended minimum on Claude Opus 5.6.